Aiko, a freelance marketing consultant, has finished installing a lead-finding add-on for Claude and restarted the app. She hasn't signed in to her Apollo.io account anywhere yet and wonders where that happens.

The Apollo plugin for Claude Code and Cowork runs on the Apollo MCP Server, and that server supports OAuth, so the sign-in is an Apollo.io login completed in the browser. The steps are the same in both products. After installation, Aiko runs this command in Claude Code or Cowork:

```
/mcp
```

She selects the **Apollo** server, clicks **Authenticate**, and completes the Apollo.io login in her browser. Once that is done, all of the plugin's commands are ready to use, including `/apollo:enrich-lead`, `/apollo:prospect` and `/apollo:sequence-load`.